**The connection to my MCP server dropped in the middle of a tool call. Does Claude get told about it so it can retry?**

Not in the TypeScript client from the "Build an MCP client" tutorial. Of the errors that `callTool` can throw, only a `ProtocolError` goes back to Claude as a failed tool result. That error covers a call that the server rejected or a result that doesn't match the tool's output schema. Any other error, with a closed connection and a timeout as examples, ends the query and is shown to the user. One line in the `catch` block makes the split:

```typescript
if (!(error instanceof ProtocolError)) throw error;
```

The rethrown error leaves `processQuery`, the method running the tool loop, and the chat loop reports it.